**Q: While reviewing `api_keys` in a Compliance API effective settings response, I spotted a key whose `scopes` holds just `read:compliance_org_settings`. I don't recognize that scope. Can this key still read anything with it?**

That scope grants no access now. Before June 30, 2026, the effective organization settings endpoint required `read:compliance_org_settings` as its own separate scope. It was then retired, so nobody can select or grant it when creating a Compliance Access Key, and a key carrying only that scope gets 403 Forbidden from the endpoint.

Such keys remain in the `api_keys` list on purpose, so that you can audit them and clean them up. If a job still depends on that key for reading settings, give it a new Compliance Access Key created with `read:compliance_org_data`.